Whether a customer is eligible for zero data retention (ZDR) decides which workspace a Covered Model request should go through, and the platform's product makes that decision request by request. For a platform offering ZDR on Claude under the Legacy ZDR setup, there are two ways to direct the request. With a key scoped to the whole organization, every request carries a workspace ID header. Otherwise, the platform creates a separate API key in each of its Claude Console workspaces.